**I'm about to write a parser for the chat list that the Compliance API sends back. What does the outer JSON look like, and are the chats in any particular order?**

A response from `GET /v1/compliance/apps/chats` has four top-level fields:

- `data` is an array of chat metadata objects.
- `has_more` is a boolean that says whether more records may exist beyond the current result set.
- `first_id` is a pagination cursor for the start of the result set, a string or null.
- `last_id` is a pagination cursor for the end of the result set, also a string or null.

The chats in `data` come in chronological order, time ascending, by the request's `order_by` key. That key defaults to `created_at`, and chats with the same value are ordered by id.